**Our REVIEW.md has grown into a giant index, about 80 links to style guides. Could that be why Code Review ignored it?**

Yes. Claude Code's Code Review skips a `REVIEW.md` file, where a repository keeps its review instructions, if it carries more than 64 Markdown links. The **Claude Code Review** check run then includes the wording "they link to a file this pull request modifies, or carry more links than the review checks".

Trim the file to 64 links or fewer. This cause applies to the root `REVIEW.md` and to those in subdirectories, and for the root file you should also check the files it includes. The same message covers malformed links and links to files the pull request changes, so check for those too.